**Connect workload** is the button on the Claude Console page `platform.claude.com/keys/workload-identity` that leads to guided setup for Workload Identity Federation. After clicking it, pick the **Google Cloud** tile. The wizard then takes you through three steps: registering the issuer, creating a service account and creating a federation rule. The issuer and rule values you type there are the same ones you would send to the Admin API.